**`/claude-api migrate`, `upgrade` and `api-version` in Claude Code**

These three subcommands of Claude Code's bundled `/claude-api` skill each update a different part of an integration:

* `migrate` updates existing Claude API code to a newer model. It predates v2.1.221.
* `upgrade` moves the project's Anthropic SDK to a new major version and updates the code for that version's breaking changes. It needs v2.1.236 or later.
* `api-version` updates Claude API code for a newer API version, then switches requests to that version. It needs v2.1.307 or later.

```text
/claude-api upgrade
```